**Feature-off keys that stay off on a computer (Claude Desktop)**

`browserExternalPageTools`, `disableMobileSimulatorTools`, `disableBrowserExternalNavigation` and `disableRemotePreviewScripts` are managed settings keys that turn off Claude Desktop features. When one of them turns a feature off in a computer's highest-ranked MDM policy or managed settings file, the feature stays off on that computer, even if server-managed settings (those pushed through the admin console) leave the key unset or allow the feature. The first three keys need Claude Desktop v4.4212.0 or later for this behavior. `disableRemotePreviewScripts` needs v5.1231.0 or later for the Browser pane. Don't use a user-level `HKCU` registry value for this. Re-enabling the feature means removing the value wherever it was set.